**Q: Getting a 400 on linked billing requests that use code execution, but only when the customer pays. Why?**

That 400 is expected. With linked billing (beta), where a customer links its Claude Console organization to your app and Anthropic bills it directly, a customer-paid request can't use billable code execution, and the API rejects the combination with a 400 error.

Send those requests as platform-paid, meaning that your own organization pays for them. A platform-paid request is one sent without `billing_policy`. Because the payer is chosen per request, the customer can keep paying for its other eligible requests. Tell customers which features bill them, since the code execution feature won't.